Claude Cowork takes real actions on files and in connected tools, and Anthropic describes several controls over them. The user chooses the folders and tools, and Claude is designed to work only within that selection. Deleting anything requires the user's approval. When permissions settings are enabled, Claude shows its plan and waits for approval before anything significant. The user can redirect or stop it at any time.